An escape-room designer's puzzle generator validates its `model` setting against an allowlist, and the developer wants every current Opus and Fable option on it. The app calls Claude Models on Google Cloud (Anthropic managed), which uses the same model IDs as the Claude API.

| Model | Model ID |
| :--- | :--- |
| Claude Opus 5.6 | `claude-opus-5-6` |
| Claude Opus 5.5 | `claude-opus-5-5` |
| Claude Opus 5 | `claude-opus-5` |
| Claude Opus 4.8 | `claude-opus-4-8` |
| Claude Opus 4.7 | `claude-opus-4-7` |
| Claude Opus 4.6 | `claude-opus-4-6` |
| Claude Fable 5.2 | `claude-fable-5-2` |
| Claude Fable 5.1 | `claude-fable-5-1` |
| Claude Fable 5 | `claude-fable-5` |

Claude Opus 4.5 (`claude-opus-4-5-20251101`) is offered too, but it is deprecated, so the developer leaves it off. An ID on the list returns a 404 `not_found_error` if the Anthropic organization lacks access to that model.